**Q: Some things Claude in Microsoft Foundry doesn't support must have workarounds, right? Which ones, and what do I do instead?**

Three unsupported features come with a designated alternative:

- **Server-side fallback**, which is the `fallbacks` parameter: use the client-side fallback pattern.
- **Signing in with Claude**: create your app in an organization on the first-party Claude API.
- **User profile endpoints** (`/v1/user_profiles`): create the profiles on the Claude API.

All three are unsupported on Foundry under both hosting options, so moving a deployment from Hosted on Azure to Hosted on Anthropic won't enable them. Note where each alternative lives: the first moves the work to the client side, and the other two take place on the Claude API, outside your Foundry resource.